An unexpected email invitation (beta) to a Claude artifact can be declined without the sender being told, in a way that also prevents that person from sending you further email invitations. One click does this, and it is available in two places. The invitation page shows it as "Didn't expect this? Report this invitation," and the email from Claude shows it as "Report this invitation."